# Auto mode in Claude Desktop on 3P: switching it on and shaping it

Auto mode is a mode of Claude Desktop on 3P in which a safety classifier reviews the actions Claude takes and blocks any that it judges risky. The mode is only usable with a model that supports it. Administrators govern it mainly through two configuration keys, one for availability and one for rules.

Availability is the job of `autoModeEnabled`, which has three states. Left unset, it makes Code sessions offer Auto mode, and a new session starts in that mode unless the user has already picked a different one or a Claude Code `permissions.defaultMode` applies. The value `true` extends the offer to tasks in the Claude tab. The value `false` takes Auto mode out of both tabs.

The classifier's reach extends past Auto mode itself. For as long as Auto mode is available, the same classifier decides shell commands in Plan mode. From Claude Desktop 20.12914.0 on, it also decides certain tool calls in Code sessions that are in Plan mode, namely calls to tools of your MCP servers and built-in connectors that the server marks as read-only. When the classifier allows such a call, Claude uses the tool without asking the user, unless your configuration sets that tool to `ask`.

Rules come from `autoModeRules`. This key tells the classifier what your organization trusts and adds block rules and allow rules, and its value is the same one that Claude Code's `autoMode` settings take. It covers tasks and Code sessions, including Code sessions on an SSH host. A `claude` command that runs in a terminal or in a session's shell doesn't receive it.